Some tools and data are not visible to Claude from the filesystem, and Anthropic teaches MCP servers as the way for Claude Code users to reach them. The same lesson includes "the plugins and GitHub app worth installing on day one," in Anthropic's phrasing. This material belongs to the 90-minute "Claude Code: Advanced" workshop, where it is titled "Claude wired into your world."